**"The background service did not respond"**

A report that the background service did not respond, whether it comes from `claude logs` or from attaching or peeking in Claude Code agent view (research preview), usually points to a stalled supervisor process. The fix is to stop it and let the next `claude agents` start a replacement. Timing matters on macOS and Linux, where background sessions stop if roughly a minute passes after the old supervisor ends with no new one running. To keep sessions alive across the swap, the stop command needs the `--keep-workers` flag:

```bash
claude daemon stop --any --keep-workers
```